The `group` value in a `roles` pair can be an exact group name or a pattern. The pairs sit in an `auth.issuers` entry, which configures one OpenID Connect issuer on a self-hosted Claude Managed Agents server. In a pattern, `*` stands for any run of characters and `?` stands for one character. If several pairs match a caller's groups, the highest matching role wins. With no match at all, `default_role` applies when it is set.

```yaml
roles:
  - group: "eng-*"     # eng-search, eng-billing
    role: developer
  - group: "site-?"    # site-a, but not site-ab
    role: user
```